Splitting a chapter-length city history into three prompts and gluing the answers together was a walking-tour startup's workaround. A single non-streaming call with `max_tokens` of 30,000 had failed with an `AnthropicError`, and the typesetting step needs one finished text.

The Anthropic TypeScript SDK refuses a non-streaming Messages request when `max_tokens` is above 21,333 and no `timeout` is set. Streaming is the recommended fix, and it doesn't force the code to handle partial output. `client.messages.stream()` starts the stream, and `finalMessage()` returns the complete message:

```typescript
const client = new Anthropic();

const stream = client.messages.stream({
  max_tokens: 30000,
  messages: [{ role: "user", content: "Write a history of Lisbon's old quarters." }],
  model: "claude-opus-5-6"
});
const message = await stream.finalMessage();
```

The gluing code can go, and the typesetter reads `message.content`. Code that wants to read the events itself passes `stream: true` instead.